**Q: I'm defining a Linear tool for a Managed Agents agent that my backend will execute. Where in the tool definition does the API key go?**

Nowhere. A Claude Managed Agents custom tool for host-side calls is declared on the agent template with no credentials at all. In TypeScript, the declaration looks like this:

```ts
tools: [{ type: 'custom', name: 'linear_graphql', input_schema: { /* query, vars */ } }]
```

It gives `type: 'custom'`, a `name`, and an `input_schema` describing the arguments, here a query and its variables. The Linear key stays in your backend, the process that reads the session's event stream. When an allowed `agent.custom_tool_use` event named `linear_graphql` arrives, that process makes the request with its own key and sends back `user.custom_tool_result`.